The NVIDIA DOCA plugin in the Claude marketplace lists its skills under the heading "What's included." Among them are these six:

- doca-aes-gcm
- doca-argp
- doca-argus
- doca-bare-metal-deployment
- doca-bench
- doca-bf3-deployment

Each name starts with the prefix "doca-" followed by the topic it handles. The plugin as a whole is meant for developing, deploying, operating, and debugging applications on BlueField DPUs and ConnectX networking devices.